**Our alert text says "600/min exceeded" for any 429 the Compliance API sends. A teammate says that's misleading. What else could it be?**

Your teammate is right. Besides the shared limit of 600 requests per minute, these can produce a 429:

- a second request budget on the remote (cloud) session endpoints
- a lower limit on the remote session list for `order_by=updated_at`
- the Security posture endpoint's own lower limit
- a separate delete budget, which project or file deletes in the new projects experience can exhaust

One more 429 comes from no request budget. On a very large session, the messages endpoint for local sessions (those on users' machines) might return "Server busy reading large transcripts". That is not a rate limit and not a limit on your organization. Put the endpoint in the alert so the cause is easier to identify.